Sealed Safety Data contains three things: prompts, responses, and model reasoning. All of it is encrypted in Anthropic's format. Enterprise Frontier Safeguards (EFS, in beta) writes it to a bucket in your own cloud account, yet owning the bucket gives your team no ability to read it. The readable copy of a prompt and response intended for your team is a different item, called a Transcript.